The **Conversation** tab of a GitHub pull request can hold findings from Claude Code's Code Review that don't appear as inline comments on the diff. They take two forms there. One is a comment from Claude on a whole file. The other is a part of Claude's review body under the heading **Additional findings**. Check both when the **Claude Code Review** check run title says issues were found and the diff shows no inline review comments.